**Q: What do I pass as the product if I want Claude's Slack activity from the beta Analytics API?**

Use `claude-tag`. In the Claude API's beta organization Analytics reference, `claude-tag` stands for Claude Tag, the Claude product in Slack. It is one value of `BetaAnalyticsProductFilter`, the type that lists the publicly documented product surfaces. That type has 10 values in total, and `"chat"`, `"chat_cowork_unified"` and `"claude-tag"` are among them.

Pay attention to the spelling. `BetaAnalyticsProductFilter` writes the Slack product with a hyphen, `claude-tag`, whereas the separate `BetaAnalyticsUsageCostProductFilter` type writes it with an underscore, `claude_tag`.